Conversations that Claude Enterprise has deleted under a short window cannot be recovered, and lengthening the window afterward does not bring them back. An admin remains free to pick a new period at any point, but the earlier deletions are permanent. The setting that behaves this way is data retention, one of four that need extra care when a company rolls out Claude Enterprise.